**Invoked Commands and the Scheduled Agent: A Comparison**

Work in the Product Counsel Plugin, part of Anthropic's claude-for-legal repository, starts in one of two ways. Commands run when a person invokes them while working a matter. The plugin's agent, launch-watcher, runs on a schedule.

| | `/product-legal:launch-review` | launch-watcher |
|---|---|---|
| Kind | Command | Scheduled agent |
| Starts | When invoked | Daily by default |
| Looks at | One PRD or ticket | The launch tracker (Jira/Linear) |
| Job | Full category-by-category review with action items | Spotting upcoming launches that likely need legal review |
| With a tracker connected | Pulls ticket context | Monitors the calendar |

The launch-watcher agent filters tickets whose launch dates fall in the next 30 days, and it does so per the risk calibration table, the plugin's record of what the company blocks and what it waves through. The launch review is calibrated to the company as well and is run against the company's framework. A typical invocation passes a ticket:

```
/product-legal:launch-review PROJ-1234
```

Both draw on the plugin's connectors. The `.mcp.json` file ships configured for Slack, Google Drive, Linear, Atlassian (which covers Jira issues and Confluence pages) and Asana. A connected tracker also lets the cold-start interview, the plugin's setup step, pull launch history.

One command on the invoked side manages context instead of reviewing anything. `/product-legal:matter-workspace` offers new, list, switch, close and none, and it is for multi-client private practice only. It isolates each client or matter so that context does not leak from one to another.